Developers who want to see where Claude's thinking shows up in a tool loop, what to send back to the API, and what it costs can follow a worked inventory example. With an SDK for their language and a Claude API credential in hand, they build an agent that checks made-up stock records through one `get_record` tool, reasons between lookups, and carries its reasoning into later turns. The Claude Platform tutorial covering this is titled "Build an agent that thinks across tool calls."